# Code review: an event logger for Claude API beta webhooks

The submitted Python function logs one ID per `BetaWebhookEvent`, the payload that the Claude API's beta webhooks deliver:

```python
def log_event(event: dict) -> None:
    data = event["data"]
    print(data["type"], data["id"])
```

**Comment 1: deprecated field.** `data["id"]` is deprecated, and the field named for the resource replaces it. For `session.updated`, `session.outcome_evaluation_ended` and `session.budget_reached`, that field is `session_id`. Those three types have exactly `session_id`, `organization_id`, `workspace_id` and `id` beside `type`.

**Comment 2: the thread is lost.** A `session.thread_terminated` event (`BetaWebhookSessionThreadTerminatedEventData`) adds `session_thread_id`, which identifies the session thread that the event refers to. Its other fields are `session_id`, `organization_id`, `workspace_id` and `id`. Since the prefix of its type is `session`, the deprecated `id` points to the session, and the log line never says which thread terminated.

**Comment 3: the owning vault is lost.** All four credential types (`vault_credential.created`, `vault_credential.archived`, `vault_credential.deleted`, `vault_credential.refresh_failed`) hold a pair of resource IDs in addition to `organization_id`, `workspace_id` and `id`. The credential that triggered the event is in `vault_credential_id`, and its owner is in `vault_id`. A log entry for a failed refresh should show both.

**Suggested revision for these families:**

```python
def log_event(event: dict) -> None:
    data = event["data"]
    kind = data["type"]
    if kind == "session.thread_terminated":
        print(kind, data["session_id"], data["session_thread_id"])
    elif kind in (
        "session.updated",
        "session.outcome_evaluation_ended",
        "session.budget_reached",
    ):
        print(kind, data["session_id"])
    elif kind.startswith("vault_credential."):
        print(kind, data["vault_id"], data["vault_credential_id"])
```